A bare value looks settled even when nobody has checked it. For that reason the Claude for Manufacturing plugin instructs Claude to label anything read from a plant's file as inferred, name the file, and keep the label until the user confirms the value in the relevant setup step. One question is never left to a file: Step 4 always asks for the production-day boundary, since a shift calendar gives start times but not the day a night shift's output counts toward. The `onboarding` skill names this guardrail "Mined is not confirmed".